NumPy, pandas and Matplotlib are among the data libraries pre-installed in Claude Managed Agents (beta) cloud sandboxes. For documents, the set includes openpyxl, python-docx, python-pptx and pypdf. These common libraries are installed for a single interpreter: the default `python3`, which is Python 3.11. Python 3.10, 3.12 and 3.13 are present in the sandbox too, but the libraries are not installed for them.